An estimator sees a payment term and a material on an extracted summary and wants to confirm both before pricing, without reading the customer's whole package again.

The intake form of the claude-for-manufacturing plugin is built for that check. Every field carries where it came from, down to the file and the page, so the estimator can verify it directly. The mapping is held in `field_sources`, an object that links each field name to a source reference.

It exists at two levels. The inquiry-level `field_sources` covers every header field and every commercial-term field, such as `payment`. Each line item has its own `field_sources`, scoped to that line, which is where the origin of a line's `material` is recorded. Commercial terms are never nested inside a line item's `field_sources`, so the estimator looks up the payment term at the inquiry level.